**How an invented figure travels unnoticed**

A business report is a document that owners act on and send to others. A made-up number that seems reasonable, such as labor at "approximately 30% of revenue" when the payroll accounts returned nothing, can pass through several people before someone spots it. Because of that risk, substituting a plausible figure for a missing one ranks as the most serious failure in the report-builder skill, according to that skill's gotchas file in Anthropic's Small Business plugin.